**I assumed every new `ClaudeSDKClient` starts with a cold prompt cache. Are there real numbers on what happens when you repeat a query?**

A new client does not mean a cold cache. The Claude Cookbook notebook "Migrating from the OpenAI Agents SDK", published March 9, 2026, ran the query "Coffee, $6" twice through the Claude Agent SDK for Python. Each run opened a new `ClaudeSDKClient` context with the same `ClaudeAgentOptions`:

```
Run 1: cache_creation=38728  cache_read=66272  input=    4
Run 2: cache_creation=  659  cache_read=95025  input=    4
```

`cache_creation_input_tokens` fell from 38,728 to 659, `cache_read_input_tokens` rose from 66,272 to 95,025, and `input_tokens` stayed at 4. The first run already showed cache reads because earlier calls with the same options had warmed the cache. From a cold start, expect mostly cache creation on run 1 and mostly reads on run 2.